A nursing student named Amara is talking through the heart's pumping cycle with Claude. She wants a quick picture of the valves opening and closing, but she hesitates to ask, because she expects a separate finished piece that would interrupt the back-and-forth.

Claude's inline visual fits what she needs. It is a diagram, chart or interactive piece that Claude builds as part of its reply. An inline visual is not a full artifact: the diagram streams in where the text of the answer would have been, and the conversation keeps going.

Amara can simply ask, "Draw the cycle so I can see when each valve opens," read the explanation around the drawing, and send her next question. If the visual turns out to be worth keeping past the conversation, she can hover over it and choose Save as Artifact.